Guidance for Claude on summarizing data, reading trends, spotting outliers, testing hypotheses and knowing when a statistical claim deserves caution comes packaged with the Data Analyst plugin, which Anthropic publishes on GitHub in the knowledge-work-plugins repository. Running `claude plugin install data@knowledge-work-plugins`, after adding the marketplace with `claude plugin marketplace add anthropics/knowledge-work-plugins`, installs that plugin. The piece of it that holds this statistical guidance carries the setting `user-invocable: false` and is named the statistical-analysis skill.